# Worked example: reconstructing an Inference hooks rollout

An administrator wants to know how Inference hooks, which send Claude requests to the organization's own endpoint for a verdict, were phased in. The Compliance API feed (`GET /v1/compliance/activities`) holds three `inference_hooks_config_updated` activities, shown oldest first and trimmed to a few fields. Before the first one, enforcement was off.

```json
{"enabled": true, "shadow_mode": true, "rollout_percentage": 10, "reset_circuit_breaker": false}
{"enabled": true, "shadow_mode": null, "rollout_percentage": 100, "reset_circuit_breaker": false}
{"enabled": true, "shadow_mode": false, "rollout_percentage": null, "reset_circuit_breaker": true}
```

**First record.** Ten percent of requests and uploads were inspected, since `rollout_percentage` is a 0–100 figure for the state after the change. Shadow mode was on, so the endpoint still received prompts and files or their details, but its verdicts blocked no request and no upload. `reset_circuit_breaker` is false, meaning that the update made no explicit request to clear the circuit breaker. Any tripped breaker was cleared anyway, because an update that enables enforcement clears it.

**Second record.** Inspection rose to 100 percent. The null in `shadow_mode` says that this update left shadow mode alone, so it was still on from the first record. Had the breaker tripped in the meantime, it would have stayed tripped: a tripped breaker survives an ordinary configuration update.

**Third record.** Shadow mode was switched off. The null `rollout_percentage` means unchanged, so inspection remained at 100 percent. Reading that null as zero would reverse the story, because 0 disables inspection. This update also asked explicitly to clear the breaker, as `reset_circuit_breaker: true` shows.

For both `shadow_mode` and `rollout_percentage`, the value in force after a null is the most recent non-null value from an earlier activity.